Two questions stall the engineer behind a warehouse stock assistant. Pickers reach the inventory server only late in some chats, so she plans to add it with a mid-conversation `tool_addition` block, a beta Messages API feature. Can her existing toolset settings come along, and where does the access token go?

The settings carry over. An `mcp_toolset`, the object that offers an MCP server's tools, is identical inside a `tool_addition` block and inside `tools`, so `default_config` and `configs` can be included there too.

The token stays out of the message. The block identifies the server by name and never contains a URL or token; both belong in `mcp_servers`:

```python
mcp_servers=[{
    "type": "url",
    "url": "https://mcp.example.com/inventory",
    "name": "inventory",
    "authorization_token": "YOUR_TOKEN",
}]
# inside the system message's tool_addition block:
# "definition": {"type": "mcp_toolset", "mcp_server_name": "inventory"}
```

The request needs `inline-tools-2026-09-15` plus a single `mcp-client` header that the platform accepts, `mcp-client-2026-09-15` or `mcp-client-2026-11-21`.